**Is there a magic phrase for "still working"?**

*I'm new to async tools in the Claude Messages API. What wording should my first tool result use so the API knows that more output is coming?*

Wording plays no part. The `status` field decides, and a first result without it is final even when its `content` says that the work has only begun. A second result for that call is then rejected. To send more than one result, answer the call with a running result first:

```json
{
  "type": "tool_result",
  "tool_use_id": "<id of the tool_use block>",
  "status": "running",
  "content": [{"type": "text", "text": "Transcription started."}]
}
```

The call's tool must be a custom tool that the request defines, and `tools` needs the wait tool.